Changing or stopping ongoing work in a channel starts with knowing what Claude has been told to keep doing there, for instance acting on each new bug report without a tag. Asking Claude is the way to find out. Claude Tag replies with the channel's standing instructions, the name for these one-time messages that stay in effect, and the user can then alter or end one of them.